The `Active matter:` line, found under `## Matter workspaces` in the practice-level CLAUDE.md, is the single source of truth for which matter is active in the matter-workspace skill of the employment-legal plugin (Anthropic's claude-for-legal repository). No separate state file exists. The `switch` subcommand edits this line to change matters, and the `none` subcommand sets its value to the following, which means no matter is active:

```
none — practice-level context only
```